A QA engineer sees two different percentages on her Claude Code screen and suspects that one of them is a bug. One comes from Token Weather, the context-forecast mod in anthropics/claude-code-playground, and the mismatch also appeared in that mod's own testing.

The test ran in Claude Code with Claude Haiku 4.5 on a repo of five 42 KB source files. Over three turns, each reading more files, the band above the prompt went from ☀ 18% to ☂ 67% to ☇ 81%. At the 81% reading, Claude Code's own notice said 90%. The two measure against different limits. Token Weather's percentage is of the full context window, while the notice counts toward the auto-compact point, which is lower than the full window.